**`~/tunnel-logs.txt` in an MCP tunnel compromise**

`~/tunnel-logs.txt` is the file in which the engineer who runs the tunnel stack saves logs during a Claude Enterprise MCP tunnel compromise. Each further install or project gets another file name. The step has a time limit of 1 minute at most. These files can hold sensitive data, so copy each one to a safe system, but don't let the copying delay stopping the tunnel stack.